For company research in Claude, one marketplace plugin lists four tools with "search" in the name: `crustdata_company_search_by_technology`, `crustdata_company_search_semantic`, `crustdata_company_search_v2` and `crustdata_company_search_db_v2`. Its other company tools are `crustdata_company_identify_v2`, `crustdata_company_enrich_v2`, `crustdata_company_technographics` and `crustdata_employee_reviews`. The plugin that provides them is Crustdata: B2B Contacts, Prospecting & Recruiting, found in the Claude marketplace on claude.com.